**Enterprise Frontier Safeguards: who it is for**

Enterprise Frontier Safeguards (EFS) is an Anthropic offering aimed at organizations whose privacy or regulatory obligations make Anthropic-held data retention difficult. The retention in question comes from the standard policies for Covered Models, which are Claude models designated for additional safeguards, such as Claude Fable 5.2, Fable 5.1, and Fable 5. Those policies keep prompts and model completions for at least 30 days by default. EFS rolls out in phases that begin in Fall 2026.